Why does a Claude Managed Agents (beta) agent keep working from yesterday's tool list after an internal MCP server was redeployed with different tools? Wrapped MCP tools are declared as custom tools ahead of time and are not discovered at runtime, and a running session cannot gain new ones from the worker. The fix begins with a fresh declaration, placed on the agent or applied to an idle session through an agent configuration update. It ends with a restart of the self-hosted sandbox worker, the process that reads the server's tool list only at startup.